**Q: Checklist before executing a custom tool for a Claude Managed Agents session in Ruby? I want to avoid running something I shouldn't.**

A: Read `evaluated_permission` on the `agent.custom_tool_use` event before doing anything else. That event is the session's request for a tool that your own application executes, and the field tells you how the request was judged.

- If it is `ask`, the call has to be confirmed first. Run the tool only after that confirmation.
- If it is `deny`, leave the call alone completely: don't execute the tool, and don't send a reply for it.

The second rule surprises people who expect to return an error or an empty result for a denied call. A `deny` gets no `user.custom_tool_result` at all. In the Ruby SDK, where Managed Agents lives under `client.beta`, the value is compared as a Symbol, as in `event.evaluated_permission == :ask`.